An email campaign that needs a scheduled send, preview text and placeholders for personalization can be handled by an AI agent as a Resend broadcast. Six actions are available for these campaigns: creating, sending, listing, getting, updating and removing. Broadcast support is one part of the Resend connector, which Resend offers as an MCP server in the Claude marketplace.